Forgetting a file's precise title does not have to stop a search of a user's Drive. With Drive connected, Claude can still track down the specific document when the exact name has slipped the user's mind. This claim comes from the Google Drive listing in the Claude marketplace, the listing that connects Google Drive to Claude.